# An annotated continuation request

The Python SDK request below is the second call in a programmatic tool calling exchange on the Claude API. Programmatic tool calling lets Claude call your tools from code in a code execution container (tool version `code_execution_20260120` or later). In the first call, `claude-opus-5-6` wrote code that invoked `query_database`, and the API paused.

```python
import anthropic

client = anthropic.Anthropic()

response = client.messages.create(
    model="claude-opus-5-6",
    max_tokens=4096,
    container="container_xyz789",
    messages=[
        {"role": "user", "content": "Query customer purchase history from the last quarter and identify our top 5 customers by revenue"},
        {"role": "assistant", "content": [
            {"type": "text", "text": "I'll query the purchase history and analyze the results."},
            {"type": "server_tool_use", "id": "srvtoolu_abc123",
             "name": "code_execution", "input": {"code": "..."}},
            {"type": "tool_use", "id": "toolu_def456", "name": "query_database",
             "input": {"sql": "<sql>"},
             "caller": {"type": "code_execution_20260120", "tool_id": "srvtoolu_abc123"}},
        ]},
        {"role": "user", "content": [
            {"type": "tool_result", "tool_use_id": "toolu_def456",
             "content": '[{"customer_id": "C1", "revenue": 45000}, {"customer_id": "C2", "revenue": 38000}, ...]'},
        ]},
    ],
    tools=[
        {"type": "code_execution_20260120", "name": "code_execution"},
        {
            "name": "query_database",
            "description": "Execute a SQL query against the sales database. Returns a list of rows as JSON objects.",
            "input_schema": {
                "type": "object",
                "properties": {"sql": {"type": "string", "description": "SQL query to execute"}},
                "required": ["sql"],
            },
            "allowed_callers": ["code_execution_20260120"],
        },
    ],
)
```

**Three messages.** The request replays the full history. First comes the user's question, then the assistant turn with its `text`, `server_tool_use` and `tool_use` blocks, including `caller`. The third message is new and delivers the result.

**One block type in the last message.** Its `content` list holds a `tool_result` only. No other block type is permitted in a message that answers pending programmatic calls.

**Two IDs with different jobs.** `toolu_def456` identifies the call to `query_database`, so it is the value your `tool_result` puts in `tool_use_id`. `srvtoolu_abc123` identifies the code execution run. You don't answer it yourself. It returns later as the `tool_use_id` of the `code_execution_tool_result` block that the API sends when the code finishes.

**Carried-over parameters.** `container` holds the ID from the paused response, and `tools` repeats the first request's array.